**My code only handles the first tool call in a reply**

*Using Anthropic's Rust SDK. What's the idiomatic way to answer all of them and still bail out on a bad input?*

Map over `tool_uses()` and collect into an `anthropic::Result`. Given an input type like this:

```rust
#[derive(serde::Deserialize, schemars::JsonSchema)]
struct GetWeather {
    /// The city to look up
    city: String,
}
```

build the results this way:

```rust
let results = reply
    .tool_uses()
    .map(|call| {
        let GetWeather { city } = call.parse_input()?;
        Ok(call.result(format!("It's sunny in {city}")))
    })
    .collect::<anthropic::Result<Vec<_>>>()?;
```

Each call's input comes from `parse_input()` as your type, and `call.result(...)` wraps your answer to that call. Collecting gives one vector of results, and the final `?` propagates an error. Send the vector back with `MessageParam::user(results)` after adding Claude's reply. Note that the Rust SDK is in beta.